A developer building an event-ticketing back office keeps a lookup table of which helper agent asked for what, so that each answer can be addressed to the right helper. He wonders whether the table is needed.

For routing, it isn't. In Claude Managed Agents (beta) multiagent sessions, a subagent's request is cross-posted to the primary thread with a `session_thread_id` naming its origin, but the client does not send that value back. The server routes the reply by the call's id. An approval is a `user.tool_confirmation` event carrying `tool_use_id`, and a custom tool's output is a `user.custom_tool_result` event carrying `custom_tool_use_id`.

With the Python SDK, where `event` is the tool-use event being approved:

```python
client.beta.sessions.events.send(session.id, events=[{
    "type": "user.tool_confirmation",
    "tool_use_id": event.id,
    "result": "allow",
}])
```